Some replies from a ferry-booking assistant never arrive, and the developer has been guessing at the cause by deleting request fields one at a time. The assistant uses Claude Haiku 4.5 and starts each reply with a prefill, which is text in an `assistant` message placed last in `messages`. The failing calls return HTTP 400.

Guessing isn't needed, because the Claude API names the problem. On Claude 4.5 and earlier models, a prefilled request is rejected with a 400 error when the prefill ends with whitespace, or when the request also sets `output_config.format` for structured outputs. In both cases, the error's `message` says what caused it.

The developer reads that `message` first. If it points to whitespace, the end of the prefill gets trimmed. If it points to `output_config.format`, either that setting or the prefill comes out of the request.